**Is clicking through a UI the only way to register my Cloud KMS key with Claude? And do the steps differ for Claude Models on Google Cloud?**

On Claude Platform you have two routes for adding a Google Cloud KMS customer-managed encryption key (CMEK) and attaching it to a workspace. You can work through the Claude Console by hand, or you can script that part with the Admin API.

Claude Models on Google Cloud (Anthropic managed) has no separate procedure for adding and attaching the key: follow the Claude Platform steps. Two access details differ for that product. You need the `roles/claude.admin` IAM role where Claude Platform asks for Organization Admin, and you open the Claude Console from Google Cloud.